**I'm new to the Compliance API. In the security posture response, an attestation's `comment` is null. How can I tell whether nobody wrote one or the API didn't fetch it?**

Check the top-level `comments_status` field in the response of `GET /v1/compliance/organizations/{organization_id}/security_posture`. It reports whether attestation comments were read.

With `available`, the comments were read, and a null `comment` means either that there is none or that the attestation was saved moments ago. With `not_enabled`, the endpoint does not return comments for this organization, so every `comment` is null.

The field has three other values: `not_permitted`, `requires_organization_key` and `unavailable`. Under each of them `comment` is null as well. More values can be added, and your code should read any value it doesn't recognize as `unavailable`.